A developer at a bicycle-parts wholesaler sees that his inventory lookup tool for Claude has been approved, yet a colleague searching for it can't find it listed anywhere. He assumes the listing is just slow to appear.

The missing step is his own. In the Connectors Directory, where remote MCP servers and MCP Apps are listed as connectors, approval and listing are separate. To list an approved connector, the author opens its page in the developer portal at claude.ai/directory/manage and selects **Publish**.

One exception applies. If the Connection step used an option under **Users connect to different URLs** (**Multiple URLs** or **URL pattern**), the listing can be published only once it has the **Verified** label. He should also look over the URL slug of the listing page first, because it becomes permanent once published.